**`daily-production-report`: floor layouts in unattended runs, and colours**

In the Claude for Manufacturing plugin, the `daily-production-report` skill limits what an unattended run may do with the floor view, its schematic of the plant floor. Such a run never sets up, edits or re-maps a layout, and it never draws a guess. If no layout is on file, the report carries one line that says so and explains how to set one up. Colours are taken from the `OEE thresholds` line of the plant profile. Until the plant confirms such a line, default thresholds apply and the legend states that defaults are in use.